**Tenant ID field in Claude-issued setup**

**Tenant ID field in Claude-issued setup** is a setting in the Claude developer portal (https://claude.ai/directory/manage) that a connector developer sees to while declaring support for Enterprise Managed Auth, the auto-connect feature on Team and Enterprise plans. The developer sets it to **Required** or **Optional**. The step applies when both conditions are true: **Claude-issued** is selected under **Identity sources your server accepts**, and the product uses tenant IDs (`aud_tenant`), which identify a customer's workspace.